Noor has fresh potency numbers recorded in Benchling and a supervisor who will ask how they stack up against recent papers. She would rather not build the comparison table by hand again.

The Benchling integration in Claude connects Claude to Benchling data and can also pull in public literature. One example use is cross-source comparison:

"Compare the IC50 results from my last two Benchling experiments with recent PubMed articles on AAV stability."

A second is insight summarization, which suits the broader overview her supervisor may want:

"Summarize the key findings from Benchling experiments and highlight how they align with external literature trends."

Noor can adapt either prompt to her own assay. The integration is available when her organization's Benchling tenant has Benchling AI (Deep Research) and remote MCP enabled, with V3 API access including the AI Agents endpoint.